A portfolio-site builder lets its agent download theme code from a Git host. The developer added that host to the network allowlist and noted in the design review that the agent "can only pull from there."

That note is wrong for Claude Managed Agents (beta). A cloud environment grants network access by host, not by operation. Once a host is open, whether through `allowed_hosts` or through `allow_package_managers`, the sandbox can send it any request. That includes uploads such as `git push` and package publishing, using whatever credential the command supplies.

Go's module services, such as `proxy.golang.org`, are the exception: under `limited` networking they accept only some `GET` and `HEAD` requests.

Because a prompt injection in untrusted theme files could exploit this access to copy files out, the developer can set the `bash` tool's permission policy to `always_ask` or `auto`.